**When's the weekly MCP Infrastructure WG call, and where do people chat?**

There's no weekly call in the charter. The Model Context Protocol (MCP) Infrastructure Working Group initially holds working sessions as needed, with a duration still to be agreed, to review priorities, designs and ongoing work. Meetings will be published at meet.modelcontextprotocol.io, so check there for dates. For conversation, coordination starts in the Infrastructure Working Group discussion on MCP's Discord, and links to the group's channel and meeting notes are to be added once confirmed. The MCP Working and Interest Groups governance rules apply to this group.